**Does Terraform undo both kinds of hand edit?**

Two colleagues at a bike-sharing operator each adjusted the same federation rule by hand. One disabled it in the maps workspace, and the other enabled it in a new experiments workspace. The developer assumed that an apply would reverse both.

The Anthropic Terraform provider reverses only the first. The maps workspace is named by an `anthropic_federation_rule_workspace`, the resource that enables a rule in one more workspace. The next `terraform plan` shows that the rule was disabled there, and the next `terraform apply` enables it again.

For the experiments workspace, Terraform does nothing. The rule stays enabled there, and a plain `terraform plan` reports no changes, so an apply won't remove it.

If the rule has `applies_to_all_workspaces` set to `true`, either hand edit changes only its `workspace_ids` list, and the rule remains enabled everywhere.